Shoppers on a vintage bicycle parts finder usually name their bike's maker a few messages in. From then on, the developer wants the agent to search only a short list of catalogs covering that maker, without restarting the chat.

Claude Managed Agents supports this with per-tool web settings such as `allowed_domains` and `blocked_domains`, the domain lists for the web search and web fetch tools. They are part of `agent.tools`, which `sessions.update()` can change on an existing session. Updated domain lists apply for the rest of that session.

The session must be `idle`, so the update goes in between turns or after an interrupt. Since the `tools` array is a full replacement, the developer should `GET` the session, edit the domain lists and `POST` everything back, keeping the toolset's `default_config` and `configs` and each custom tool's `permission_policy`. Otherwise the policy reverts to `always_allow`. The stored agent is unaffected.